Claude for Outlook is the email and calendar part of Claude for Microsoft 365 from Anthropic. It triages an inbox in one prompt, drafts replies, and finds time across calendars. It does not send anything on its own. Drafts and calendar invites open in Outlook's native compose form, where they wait for the user to click send.